**My `.env` for self-hosted Claude Managed Agents on Docker Compose has two API keys and an encryption key. Which does what? I figured my apps send the Claude key.**

Your applications send the server API key, not the Claude one. The five entries in the Compose stack's `.env` file divide up as follows:

- `CMA_PG_USER` names the PostgreSQL database's role. The stack doesn't start without it.
- `CMA_PG_PASSWORD` is the database password.
- `ANTHROPIC_API_KEY` holds your Claude (Developer) API key, which the server uses for model calls.
- `CMA_SERVER__API_KEY` is the server API key, the one your applications send to your server.
- `CMA_STORE__CREDENTIALS_ENCRYPTION_KEY` encrypts the secrets that the server stores.

Note the double underscores in the last two names.